**July 10, 2026: a Claude Code preview opens to all users**

On July 10, 2026, Anthropic posted an update stating that a Claude Code feature had reached general availability for all users. The feature had started on March 24, 2026 as a research preview for Team plan customers, with Enterprise and API access to follow. It lets Claude handle permission decisions for the user under safeguards, and it is called auto mode.